Will Claude handle a language that has no row in Anthropic's published benchmark? Claude is capable in many languages beyond the benchmarked ones, and the way to find out for a given product is to test that language directly. Results vary: capabilities are particularly strong where a language is widely spoken and remain meaningful where digital resources are scarcer. Overall, Claude's multilingual support reads and writes most world languages written in standard Unicode characters.